**Briefing: the Hunter plugin for Claude**

Hunter is a plugin with its own page in the Claude marketplace, at claude.com/marketplace/plugins/hunter. Its subject is professional contacts: locating them, filling out what is known about them, and acting on the results. The listing names six capabilities and says that all of them work "directly in Claude."

Three of the six concern finding people and information about them. With Hunter, a user can find professional email addresses and verify them. A user can also search for contacts by domain, the part of an email or web address that comes after the @ sign or names the site. The third capability is enrichment, meaning adding data to a record, and it covers both company data and person data.

The other three, according to the listing, concern what happens to contacts afterward. Hunter organizes leads, which are prospective contacts, along with lists. It runs outreach sequences, meaning series of outreach steps. It also pushes to the user's CRM, the customer relationship management system where an organization keeps its contact and account records.

The listing describes the plugin twice. Its longer description reads: "Find and verify professional email addresses, search contacts by domain, enrich company and person data, organize leads and lists, run outreach sequences, and push to your CRM -- directly in Claude." A shorter description on the same page keeps only email finding and verification, domain search, and enrichment of company data. The listing also carries a link to view the plugin's source and shows an install count of 758.